# Questions and answers: logging typed commands with `UserPromptExpansion` in Claude Code

`UserPromptExpansion` is the Claude Code hook event that fires when a command typed by a user turns into a prompt. These answers concern a hook that records command usage.

**How does one hook catch every command?**
Leave its matcher empty, and it fires on all prompt-type commands. A non-empty matcher is checked against `command_name`.

**Which fields can the log draw on?**
Beyond the common input fields such as `session_id` and `cwd`, the event supplies `expansion_type`, `command_name`, `command_args`, `command_source`, and `prompt`.

**Can the log separate MCP prompts from skills?**
Yes. Read `expansion_type`. Its value is `mcp_prompt` when the prompt comes from an MCP server and `slash_command` when the user typed a skill or a custom command.

**What does a plugin's skill look like in the data?**
For the input `/my-plugin:example-skill arg1 arg2`, the event-specific part of the payload is:

```json
{
  "expansion_type": "slash_command",
  "command_name": "my-plugin:example-skill",
  "command_args": "arg1 arg2",
  "command_source": "plugin",
  "prompt": "/my-plugin:example-skill arg1 arg2"
}
```

The name carries the plugin prefix, and `command_source` identifies the origin as `plugin`.

**Does the script have to parse `prompt` to get the arguments?**
No. They arrive separately in `command_args`, here as `arg1 arg2`.

**Would a `PreToolUse` hook on the `Skill` tool give the same log?**
It would not. That hook records Claude's calls to the tool, and a directly typed `/skillname` never passes through it.